A progress spinner sits on screen for many minutes whenever a concert promoter asks a venue-scouting tool for every mid-size hall in a region, along with each hall's owner. The tool runs Claude Fable 5 at its default effort, and the developer has started adding loading messages to hide the delay.

Effort is a level chosen for each request on Claude Platform. It is usually treated as a cost control, but lowering it can shorten the wait too. In Anthropic's runs on DeepWideSearch, a 220-question benchmark that pairs many-row collection with multi-hop retrieval, Claude Fable 5 spent 4.5 minutes per problem at `low` effort and 7.9 minutes at its default. Each configuration had 3 runs.

To apply this, the developer sets effort to `low` for the scouting requests, times a sample, and checks that the venue lists hold up, since effort exchanges cost for intelligence.